# Database versus data source in Notion API version 2025-09-03

The `notion-api` skill in Anthropic's `claude-tag-plugins` repository separates two objects that are easy to confuse. A *database* is a container. A *data source* sits inside a database and owns a schema (its `properties`) and rows. Each object has its own endpoints.

| Task | Database | Data source |
|---|---|---|
| Read | `GET /databases/{id}` | `GET /data_sources/{id}` |
| Fields returned | `title`, `description`, `parent`, `is_inline`, `data_sources: [{id, name}]` | `title`, `description`, `properties{}`, `parent`, `database_parent` |
| Schema included | No | Yes |
| Create | `POST /databases` | `POST /data_sources` |
| Create body | `{parent:{page_id}, title, initial_data_source:{properties}}` | `{parent:{database_id}, title?, properties}` |
| Update | `PATCH /databases/{id}` | `PATCH /data_sources/{id}` |
| What an update changes | `title`, `description`, `icon`, `is_inline`, `parent` | `properties`, `title`, trash status |

The two link in both directions. A database response lists its data source IDs under `data_sources[].id`, and a data source's `parent` is its database.

Creation differs in what must already exist. A new database is placed under a page, and the `properties` supplied in `initial_data_source` must include exactly one `title` type. `POST /data_sources` adds another data source to a database that already exists.

Schema edits belong to the data source, where setting a property to `null` in the `PATCH` deletes that property. The database `PATCH` covers container-level attributes.

Rows also belong to the data source. They are fetched with `POST /data_sources/{id}/query`, whose body is `{filter?, sorts?, start_cursor?, page_size?}`, and the results are page objects. The query parameter `?filter_properties=PROPERTY_ID` is accepted on this call and can be repeated.